A data analyst assembling a freshness report asks when each repository-backed set of Plugins last finished trying to update. She can read `last_sync_ended_at` from the `anthropic_beta_plugin_marketplace` data source in the Anthropic Terraform provider (public beta). It is an RFC 3339 string giving the time at which the most recent synchronization attempt to finish did so, whatever its outcome. A recent timestamp therefore does not prove that the attempt worked; the separate `sync_status` attribute gives the outcome of the most recent synchronization.

Two special cases affect her report. For a repository plugin marketplace on which no synchronization has run yet, `last_sync_ended_at` holds the time the marketplace was created. For a plugin marketplace that is not synchronized from a repository, the attribute is null.